**Why did my agent get an error back when the MCP tool itself ran fine? It was a full table export, roughly 12 MiB, on self-hosted Claude Managed Agents.**

The size explains it. A self-hosted Claude Managed Agents server refuses any Model Context Protocol (MCP) response over 8 MiB, and a 12 MiB export crosses that line. When a response is refused, the model reads an error instead of the tool's result, so none of the exported rows reach it.

Have the tool return a smaller response, for example by exporting fewer rows per call. Getting under 8 MiB avoids the refusal but doesn't guarantee a complete read: long results are shortened, and the model might see only part of what the server stores.